**Are role IDs in the Claude Compliance API UUIDs?**

*The organization is addressed by UUID, so I figured role IDs are too and typed my database column that way.*

Change the column to a string type. The `id` on a role returned by List Compliance Roles (`GET /v1/compliance/organizations/{org_uuid}/roles`) is a string role identifier known as a tagged ID. Anthropic's sample response shows this value:

```json
"id": "rbac_role_01SGBg3kEnZrdsVR2QmyJbvD"
```

That string would not fit a UUID column. The UUID in this endpoint is the `org_uuid` path parameter, which identifies the organization. Each role inside the `data` array is identified by its own `id`, alongside its human-readable `name` and `description`.